MCP prompts, the reusable sets of user and assistant messages that a Model Context Protocol server offers to clients, should meet three standards. They should be high-quality, they should be well-tested, and they should be relevant to the purpose of the MCP server that defines them. A prompt that rewrites a document in Markdown, for instance, suits a server that works with documents.